**Q: My Zoom Meeting SDK project for Windows won't compile. I get errors about `uint32_t` and `AudioType`, plus an abstract class error on my listener. What's wrong?**

Those are two separate problems, and the partner-built Zoom plugin's `zoom-meeting-sdk-windows` skill gives each its own fix. For `uint32_t` or `AudioType` errors, the skill says to correct the include order of your headers; its guide for this is `troubleshooting/build-errors.md`. For the abstract class error, it says to implement all virtual methods of the SDK interface that your class derives from, including the ones you don't use. Its examples give unused methods empty bodies, and the required methods are covered in `references/interface-methods.md`.